A Go service at an elevator-maintenance firm prints a nonsense date for a login that was registered for Claude five minutes ago. For another login, the date looks older than a call the developer just watched succeed.

Both results fit the behavior of `last_used_at` on a Claude Tag Bundle credential (`LastUsedAt` in Go). The field is an RFC 3339 timestamp of the credential's last use. Before the first use it is `null`, which Go represents as `time.Time{}`; Python and Rust give `None`, Ruby gives `nil`, and Java gives `Optional.empty()`. The timestamp can also lag behind the latest use.

The service should show "never used" for the empty value, and it should not treat the timestamp as proof that no newer call happened. The Claude Tag API is a beta available to Claude Enterprise organizations only.